Before the final equity research report can be put together, the valuation work from Task 3 has to be finished: a price target, a recommendation of BUY, HOLD or SELL, a DCF (discounted cash flow) analysis that includes its sensitivity table, and a comparable companies analysis that includes its statistical summary. Confirming these items falls to the Task 5 checklist of the initiating-coverage skill in Anthropic's financial-services repository.